**Recipe: drop one async tool call and keep the conversation going (Claude API)**

A user has two async tool calls running, a test suite (job 7) and a documentation build (job 8), and wants the build dropped. Claude's last response contains a call to the `wait` tool that the application is holding unanswered.

1. Stop job 8 in application code. A `failed` result informs Claude that the call is over and has no effect on the work.
2. Compose the result: the job ID first, then output that Claude hasn't received, then the closing text shown below.
3. Answer the held wait call in the same message. Any `tool_use` block in the last response that lacks a result needs one here, and the recommended text for a wait call is `A result arrived.`
4. Send the message in the next request, because the conversation is still active.

```json
{
  "role": "user",
  "content": [
    {
      "type": "tool_result",
      "tool_use_id": "toolu_03",
      "content": "A result arrived."
    },
    {
      "type": "tool_result",
      "tool_use_id": "toolu_02",
      "content": "Job 8: 25 of 60 pages built. This tool call was stopped before it finished. Its outcome is unknown.",
      "status": "failed"
    }
  ]
}
```

Here `toolu_03` is the wait call and `toolu_02` is the build.

Two variations change the last step. If the application has stopped work on the whole conversation, it writes the results into `messages` and sends nothing; they take effect whenever the conversation is next sent. If the last response holds a server tool call or an MCP connector call that has no result, the separate rules for requests with server tools apply.